Writing out three levels of a nested menu by hand takes more lines than a schema that points to itself, yet it gets the tool past a restriction in the Claude API. Programmatic tool calling, which lets Claude's code call tools with code execution version `code_execution_20260120` or later, rejects any custom tool whose `input_schema` has a `$ref` cycle. A developer picks a depth, repeats the structure down to it, and uses the `description` on the innermost level to say what deeper nesting looks like. This technique is unrolling the recursion to a fixed depth.